Professional developers at small startups and at Fortune 500 enterprises share a need for AI help in delivering production-quality code quickly, according to an Anthropic customer case study. One company serving both groups, with enterprise-grade coding agents that plug straight into existing developer workflows, is Zencoder. Andrew Filev founded this provider of AI agents for software engineering, and the case study puts its global team at 60+ engineers.